A home-made script at a museum watches the logs of the service that lets Claude search the exhibit catalog. Whenever a line mentions authentication, the script tells staff to issue a new token. Last night it fired on `authentication service unavailable`.

The service is the tunnel client of an MCP tunnel in Claude Enterprise, and the script's advice is wrong for this line. For `authentication service unavailable`, and for `HTTP 503 Service Unavailable`, a new token doesn't help. The fix is to wait for the tunnel client to retry.

The museum's developer can exclude both messages from the token rule. A different line, `HTTP 401 Unauthorized`, is one that does call for checking the token's status on the tunnel's page in claude.ai and replacing the connect token.